An educator taking part in Claude Academy's AI Fluency for pK-12 Train the Trainer may want more grounding in the basics than that course provides. The suggested route to deeper foundational understanding is a separate course, which participants can choose to complete as well. Its title is AI Fluency: Framework & Foundations.